Assuming that the servers were busy, a bike-share developer moved a session export to 3 a.m. and cut its concurrency. The same 503 came back:

```text
The local-sessions index cannot currently evaluate retention overrides for this page. Try again later.
```

Load is not the cause. On the Compliance API local session endpoints (for sessions run on users' machines), this `overloaded_error` means that a retention or data-handling setting applying to one or more requested sessions could not be evaluated yet. It depends on the data and settings of the organization that ran the session, and it can persist for an extended period. The retrieve and messages endpoints word it `for this session`.

The export should not hold its paged walk open waiting. On the list endpoint, it restarts later without `page` or narrows the `created_at` window. On retrieve and messages, it skips the session until a later run.